**Token counting with the advisor tool**

Token counting on a Claude API request that includes the beta advisor tool (`advisor_20260301`) returns only the input tokens of the executor's first iteration. The executor is the request's main model, and the advisor is the stronger model it consults. For a rough advisor estimate, count again with the same messages and `model` set to the advisor model, such as `claude-opus-5-6`. The call takes these forms:

- HTTP: `POST /v1/messages/count_tokens`
- Python: `client.beta.messages.count_tokens()`
- TypeScript: `client.beta.messages.countTokens()`
- CLI: `ant beta:messages count-tokens`